A person who holds OnePay accounts and wants to ask Claude about them, in order to understand their finances better, needs Claude connected to those accounts. The Claude marketplace carries an entry for this purpose. It is named OnePay, it appears at claude.com/marketplace/plugins/onepay, and its description opens with the sentence "Connect Claude to OnePay to better understand your finances."